**Q: Can I spread one MCP tunnel over, say, five machines for extra redundancy?**

Five is over the limit. In Claude Enterprise, all installs of one MCP tunnel (each a deployment of the tunnel stack on a cluster or host) can run at most three tunnel clients in total. The cap applies to the tunnel as a whole and not to each install separately.

Count one tunnel client for every Helm pod and one for every Docker Compose host, since an added Docker Compose host runs a single client. Three Docker Compose hosts use up the allowance, and so does one cluster with two pods plus one Docker Compose host. Add up what is already running before you plan another install.